A developer building a recipe app wants to add a button that rewrites any recipe for a smaller number of servings. She has written the backend function that should send the recipe to Claude, but she has nothing yet that gives her code permission to make the call.

What she needs on Claude Platform is a Developer API key: a secret that lets code call Claude through the Claude API. She creates it in the Claude Console at platform.claude.com, on the API keys page, by clicking **Create key**. Because the key is a secret, she stores it somewhere safe, such as a secrets manager. She then places it in the environment variable that the SDK and the CLI read:

```bash
export ANTHROPIC_API_KEY="sk-ant-..."
```